# Code review: error paths and limits in an MCP code-mode host (TypeScript)

The change under review adds programmatic tool calling to a Model Context Protocol (MCP) host: the model writes a script, a sandbox runs it, and generated wrappers send each call to the host. This is one generated wrapper:

```typescript
function ticketing_createIssue(input: {
  title: string;
  body?: string;
  priority: "low" | "medium" | "high";
}): Promise<{ issueId: string }> {
  return mcp.callTool<{ issueId: string }>("ticketing_createIssue", input);
}
```

**Approved: no credentials in the signature.** The function takes only tool arguments. API keys and tokens stay with the host, which adds authentication when it forwards the call to the ticketing server.

**Change requested: tool errors.** The patch throws only on transport failures. An MCP tool error is not a transport failure; it comes back as a successful response carrying `isError: true`. The wrapper should turn that flag into a thrown exception, so that a model-authored script like this one reaches its `catch` block:

```typescript
try {
  await ticketing_createIssue({ title: "Error: disk full", priority: "high" });
} catch (err) {
  console.log(`Ticket failed: ${err}`);
}
```

**Change requested: uncaught errors.** When a script dies on an error it did not catch, the patch discards the run. Return the error as the script's result, which lets the model self-correct. Reporting partial side effects that were already committed, such as tickets filed before the crash, is the model's responsibility.

**Change requested: limits.** Sandbox execution has no timeout and no memory limit, so nothing stops a runaway script. Set both. Console output is also passed along raw; validate and truncate it before it goes back to the model.